`DeleteSession` gives sessions something agents lack on Claude Platform on AWS: agents can only be archived, while sessions have both an archive and a delete IAM action.

```text
ArchiveSession  POST /v1/sessions/{id}/archive
DeleteSession   DELETE /v1/sessions/{id}
```

Blocking every write route under `/v1/sessions` means denying this pair together with `CreateSession` (`POST /v1/sessions`) and `UpdateSession`. One exception remains after those denies: a principal holding `ProcessEnvironmentWork` can still stop a session that runs in a self-hosted environment.